In a large monorepo, Claude Code's default of loading every CLAUDE.md it finds can pull in instructions from teams whose work has nothing to do with yours. You can leave those out by listing glob patterns or absolute paths, which are compared with each file's absolute path:

```json
{ "claudeMdExcludes": ["**/vendor/**/CLAUDE.md"] }
```

This array is the `claudeMdExcludes` setting, accepted in user, project, local and managed settings. It has no effect on managed policy CLAUDE.md files; only user, project and local memory files can be skipped.